**Porting stream error handling between Claude API SDKs**

A team moving streaming code from one language to another has to translate its handler for error events, meaning errors that the Claude API delivers inside a stream. Ruby code rescues the class it also uses for error responses, `APIStatusError`, and PHP does likewise with `APIStatusException`. Java has a separate class for the case, `SseException`. Rust matches the pattern `StreamError::Event(error)`. Go passes `stream.Err()` to `errors.As` with a `*anthropic.Error` target, written `errors.As(stream.Err(), &apierr)`.

```java
try {
    // read the stream
} catch (SseException e) {
    // error event in the stream
}
```